**Q: I need typed fields out of Claude for later workflow steps. With the Claude Code Base Action, I have to parse the whole execution log myself, correct?**

That is possible, but the action's README recommends a different route for typed automation output. Pass `--json-schema` in the `claude_args` input, then read `steps.<id>.outputs.structured_output`, where `<id>` is the id of the step that ran the action. When `--json-schema` is provided, the `structured_output` output is a JSON string containing the structured fields.

For a step with the id `code-review`, you would read `steps.code-review.outputs.structured_output`. The README prefers this to parsing the full log that the `execution_file` output points to.